**My understanding is that when Claude Duet signs in somewhere with the 1Password connector, the password itself never gets shown to Claude Duet. Do I have that right?**

Yes, according to the connector's listing in the Claude marketplace. It says: "1Password fills your login directly into the page, so Claude Duet can't see your password." Claude Duet's part is to request a login when a task reaches a site that needs one. After you approve the request and choose a login, 1Password does the filling. The listing presents this as the way the connector keeps your passwords private.